**Claude acts in Linear under its own credential**

When someone in a channel thread asks Claude to file a Linear ticket, the request to Linear is not made with that person's login or key. Claude holds a credential of its own for the service and uses it for the connection. This is how the Linear connector in Claude Tag works: the connection rests on Claude's credential, entered in the connect form as "Claude's API key", and on no person's credential.